**The first-week plan Claude drafted turned out well. How do I avoid rewriting that request for every hire?**

Save it as a skill, which is a saved set of instructions for one task:

1. In the same chat, ask Claude to turn the request into a skill called first-week-plan.
2. Save the skill when Claude finishes.
3. Test it once. Open a new chat in the project that holds your onboarding files, type `/first-week-plan` with the same details, and compare the two plans.
4. For each later hire, first replace the manager's notes in the project, then type `/first-week-plan` and the new details.

If skills are off for you, keep your first message and reuse it instead.